**400 error after adding a custom tool to a Managed Agents agent**

When a Claude Managed Agents (beta) request that introduces a user-defined tool fails with a 400 error, one thing to check is what the tool is called. Calling it `bash` or `grep` triggers the error, because those duplicate built-in agent tools. So does starting the name with either of two prefixes, `ant__` and `mcp__`. A name like `get_weather` avoids all three problems and satisfies the naming rule for new custom tools.